A hospital supply company is rolling out the Claude app to 400 office staff, and Amara, the IT manager, has to decide how new versions will reach them. Her team is small and would rather not package software every week.

A third-party (3P) deployment of Claude Desktop offers three update options:

- Leave auto-update enabled. This is the recommended choice, because fixes reach users without IT intervention.
- Switch to a slower release channel by setting `releaseChannel` to `staggered`, so devices get releases later. This key has no effect on Linux or on Microsoft Store installs.
- Disable auto-update by setting `disableAutoUpdates` to `true`, and distribute new versions through the company's mobile device management (MDM) tool on its own schedule.

The first option suits Amara's staffing. The third would hand her team the job of delivering every version.